**Rules shared by every geometry path in rfq-to-quote**

The rfq-to-quote skill in Claude for Manufacturing applies common rules to all of its geometry paths, the routes by which a part gets modeled. It states that "Tolerances are read, never inferred". When a general-note tolerance is applied to a feature, the note is cited. A feature whose tolerance the drawing does not give, and no note covers, is placed on the `unreadables` list instead of receiving an invented value. In addition, every path passes an integrity check before and after its CAD step, and every path stops at Gate 3 for the estimator.